**Tuning plan: batch size and `max_tokens` for Claude content moderation**

Two numbers need attention once an application moderates several messages per Claude API request. Batch size is the count of messages packed into one prompt. The `max_tokens` parameter caps the length of Claude's reply, which is a JSON list of flagged messages with their categories and explanations.

**Starting point.** The Python batch example in Anthropic's content moderation guide selects the Haiku model to keep costs down and allows 2048 output tokens, up from the `max_tokens=200` used by the single-message function `moderate_message_with_definitions`. Here `client` is the Python SDK client and `assessment_prompt` holds the messages and unsafe categories.

```python
response = client.messages.create(
    model="claude-haiku-4-5-20251001",  # Haiku for lower costs
    max_tokens=2048,  # raised to handle batches
    messages=[{"role": "user", "content": assessment_prompt}],
)
```

**Step 1: vary the batch size.** Run the same set of comments in groups of different sizes. Larger groups can lower costs, although quality might drop slightly, and the optimal size for a given application might only emerge through experimentation. Precision and recall are suitable metrics for tracking the quality side.

**Step 2: revisit `max_tokens` at each size.** A reply that covers more messages can run longer, so the parameter might need a higher value than 2048 to accommodate it.

**Step 3: check the model's ceiling.** Every model has a maximum number of tokens that it can output. Look up the limit for the chosen model in the All models table, and repeat the check after switching models.

**Step 4: record the pair.** Keep the chosen batch size and `max_tokens` value together with the cost and quality measured for them, so that a later change to either number can be compared against a baseline.